Private hostname and private IP address are the two methods that self-hosted Claude Managed Agents offers for allowing a Model Context Protocol (MCP) server on a private network. The hostname method fits a name that resolves into `10.0.0.0/8`, `172.16.0.0/12`, or `192.168.0.0/16` and whose DNS records you control. The IP address method covers servers in any other range, and cases where you don't control DNS. Since your other allowed MCP servers can redirect requests to a listed address, list one only when you trust them.